An auction house photographs around 500 lots for each estate sale and asks Claude to spot items that belong together as sets. Its backend carries two old workarounds: it slices the photos into groups of 100, and it tracks very large prompts against a separate quota counter.

Both limits changed on the Claude API on March 13, 2026. First, the media limit rose from 100 to 600 images or PDF pages per request, on the condition that the request used the 1M token context window. A 500-photo sale fell under that count, so matching items no longer had to land in different groups. Second, Anthropic removed the dedicated 1M rate limits for all supported models, and standard account limits applied across every context length. The separate counter could go, but large prompts still fell under the account's standard limits.